**Recognizing a Zoom request that needs the REST API**

A request to create a meeting, move one to a new time, delete a scheduled one, or see every meeting scheduled for the week is a request for the Zoom REST API, not Zoom MCP. "Move my Q1 planning meeting to Friday at 3pm Pacific." is one such prompt, and "Show me all my scheduled meetings for this week." is another. Both come from a list of four headed "Example Prompts That Should Route to REST" in the `zoom-mcp` skill, which ships with the Zoom plugin for Claude in `anthropics/knowledge-work-plugins`.